Claude Fable 5.2 and Claude Mythos 5.2 read each other's `thinking` blocks. They also read blocks from Claude Opus 5.5, Claude Sonnet 5.5, Claude Haiku 5.5, Claude Fable 5.1, Claude Mythos 5.1, Claude Opus 5, Claude Fable 5, Claude Mythos 5 and earlier Opus, Sonnet and Haiku models. Moving a conversation from any of those onto either model keeps the earlier reasoning, on every platform that offers both models. The `input_transformations` list, where dropped blocks are reported, is then `[]`.